A `404` from the beta project tag endpoints doesn't always mean that a claude.ai project was deleted. A project in the new projects experience returns the identical error when it is usable only on devices that people registered as trusted, since an Admin API key has no device attached. Such a project keeps its tags, and there is no API that identifies it as restricted. The cause in this case is protection with trusted devices.